Drivers at a ferry terminal type questions into a kiosk and see only Claude's reply. The replies are accurate and the bill is fine, but the line moves slowly, so the developer considers tinkering with how Claude reasons.

Nothing here calls for changing thinking, the step in which Claude works through a problem before answering. By default in the Messages API, Claude thinks when a request calls for it, and the response leaves out the text of that thinking. That default fits an app that shows only answers whose quality and cost meet its needs.

The kiosk's one complaint is waiting time, and fast mode is the feature for getting the same response written sooner. Adjusting thinking would make sense under different symptoms, such as shallow answers to hard questions or paying for more reasoning than routine requests need.